**How does Charlotte AI deal with alert noise? And what was it trained on?**

CrowdStrike Charlotte AI, CrowdStrike's agentic security analyst, automates triage. Its Claude Marketplace listing says that it triages detections, filters false positives and "surfaces only what matters." As for training, the listing describes the product as "Trained on decisions of elite analysts" and presents the feature under the heading "Automate triage with battleground intelligence". It also claims ongoing improvement: "Charlotte AI gets smarter with every threat stopped." The descriptions of the training, the filtering and the improvement over time are all the listing's own claims about the product.